Some organizations want the Claude Code CLI to refuse to start on stale or missing policy: it should wait for a fresh fetch of server-managed settings and exit if that fetch fails. This fail-closed startup comes from the managed setting `forceRemoteSettingsRefresh`, a Boolean that is `false` until an administrator sets it to `true`. Developers whose credentials have expired can still sign in again, since `claude auth` subcommands are left out of the block. Sessions that never fetch server-managed settings don't wait at all.

```json managed-settings.json
{
  "forceRemoteSettingsRefresh": true
}
```